**Q: Added a teammate as a tester on my MCP server. New file transfer tool still not showing in Claude. Why?**

Most likely your teammate connected to the connector before you added the account. Claude can keep an account's `tools/list` response, the list of tools your MCP server returned, for up to about six hours. If the account connected first, a new tool can take that long to appear.

The order that avoids the wait is to add each test account on your server first and let it connect to the connector afterward. This matters when you show an unreleased tool only to test accounts, a setup that also needs `cacheScope` set to `"private"` in all your `tools/list` responses.